The Claude Science desktop app on Linux runs sandboxed analysis processes inside a separate PID (process ID) namespace, which gives them an isolated process view. As a result, host-level endpoint detection and response (EDR) tools won't see them as ordinary children of the app. macOS differs here, because its sandboxed processes are ordinary child processes that EDR can see. This covers the closed standalone app, whose access ended on December 16, 2026, or January 8, 2027 for Enterprise.